An internal tools developer keeps a catalogue of the company's design projects. To catch renames, his script saves a nightly copy of every name and description and compares it with the previous night's.

The Compliance API activity feed can tell him which projects changed. The activity `design_project_updated` records an update to a Claude Design project's metadata:

```
GET /v1/compliance/activities?activity_types[]=design_project_updated
```

`design_project_id` says which project was updated, and the optional `updated_fields` array lists the names of the fields that changed, such as "name", "description", "project_type" or "design_systems".

`project_type` needs care in this activity. It gives the type after the update ("project", "template" or "design_system") and is present only when the update changed the type. For a simple rename it is missing, so his script should keep the type it already has for that project.